**Q: I'm building a fairly involved agent with the Claude Agent SDK. Is there anything built in for delegating work, checking in with the user, or keeping a task list?**

Yes, the built-in orchestration tools handle those jobs:

- `Agent` spawns subagents, so work can be delegated.
- `Skill` invokes skills.
- `AskUserQuestion` asks the user a question.
- `TaskCreate` and `TaskUpdate` track tasks.

The task-tracking pair comes with a condition. Some models don't get the task-tracking tools, and on those models Claude Code provides `TaskCreate` and `TaskUpdate` only when you opt in. If your agent never seems to have those two tools, check whether your model is in that group and whether you have opted in.